**How to verify an EFS workspace before sending real traffic**

Use these steps after turning on Enterprise Frontier Safeguards (EFS, in beta) for a Claude Platform workspace. They confirm that Sealed Safety Data (prompts, responses, and model reasoning, encrypted in Anthropic's format) is reaching your own bucket.

1. Identify the bucket that you selected under **Sealed Safety Data storage** for the workspace in the Claude Console.
2. Find out whether any other workspace already sends data to that bucket. If one does, new objects can't prove that this workspace's change took effect. Ask your Anthropic account team before you send real traffic.
3. Send test requests to the workspace. Keep them free of sensitive data, because Sealed Safety Data might go to Anthropic-managed storage until your bucket selection takes effect.
4. Watch the bucket for new objects under `slab/` or `safeguards-data/slab/`. They start to appear once the selection is in effect.
5. Note when the first new object arrives, and hold real traffic until 10 minutes have passed from that moment.

Access is a separate check, made in your own logs. For an Amazon S3 bucket, open **Event history** in AWS CloudTrail and look in `us-east-2`. That region is the right one no matter where the bucket itself is located. Your logs can show who reaches both the S3 bucket and your customer-managed encryption key, if the workspace uses one. A caller other than the ones you expect is something to report to your Anthropic account team.